**Checking how a Claude Code Base Action run went**

After Claude Code finishes in a GitHub Actions step, a workflow may need to know whether the run worked and where its log is. The Claude Code Base Action answers the first question with a status of 'success' or 'failure' in the `conclusion` output, and the second with the path to a JSON execution log in `execution_file`. These are two of four outputs in total; the remaining pair is `session_id` and `structured_output`.